Two probes were enough for a real-estate listing writer to find a low-cost Claude setup that passes its eval. Then the founder asks how much better the listings could be if money were no object, and nobody knows. A cost-reduction walk over model × effort combinations (cells) never fires the expensive corner by construction, so a migration that passes early never learns what the top tier at high effort would have bought.

The fix is one declared quality probe. Run either the top-right cell (top tier, high effort) or the frontier tier above the grid at low effort, as a single quality-reference cell. Keep it outside the cost walk and mark it as a quality reference in the plan. Teams usually want this number once, and it can be skipped on a tight budget.